**What should I upload so Claude can visualize a concept for me?**

*I want Claude to build a visual explanation of orbital mechanics in our chat. I assume I need to attach my textbook chapter or lecture notes first?*

You don't need to upload anything. For an inline visual, a diagram or interactive piece that Claude builds within its chat answer, the prompt carries the context. Put two things in it. State what you already know, which tells Claude where not to start. Then name what isn't clicking, which tells Claude what to build the visual around. For orbits, that could be: "I understand that the planet speeds up when it's close to the sun. But I don't understand why that trade-off exists."